Agent Skills package three kinds of content for Claude: instructions, metadata and scripts, of which the scripts are optional. A Skill is reusable, so the same package can serve many tasks. Claude uses a Skill automatically when it is relevant to the task at hand. On Claude Platform the feature covers both Anthropic's pre-built Skills and Custom Skills that you write.